Lena's pre-merge script wraps a slash command in print mode, `claude -p '/code-review ultra'`. It returns quickly, and the log never contains a single bug.

That pattern can't deliver results. Where ultrareview is available (the research-preview cloud review in Claude Code), `claude -p` launches the review and exits without waiting for it, so the findings never reach her script. When the review would bill usage credits, the `-p` run can even stop without launching anything. The fix is the dedicated subcommand, which starts the same review, blocks until it finishes, and prints the findings to stdout:

```bash
claude ultrareview
```

Lena should replace the `-p` line with this one. The subcommand needs a claude.ai sign-in, plus usage credits turned on once any free runs are spent.